A pull request at a sawmill's software team changes one thing: Claude, which already clicks through the desktop cutting-order app, may now also edit files and run commands.

```python
tools=[
    {"type": "computer_toolset_20260801"},
    {"type": "text_editor_20250728", "name": "str_replace_based_edit_tool"},
    {"type": "bash_20250124", "name": "bash"},
]
```

The reviewer blocks it, because the Python loop was copied from Anthropic's sample agent loop for the computer use tool. That sample's `tools` array declares only the computer use toolset. Its `process_tool_calls` helper answers only computer use member calls, and the loop treats a turn with no answered calls as complete. If Claude's turn holds nothing but a `bash` call, the helper returns no results and the loop exits as though the job were finished.

The application must dispatch the bash and text editor `tool_use` blocks in the same pass as the computer use calls, so that every block gets its `tool_result`.